A utilization review coordinator at a health plan finishes a review with Claude and wants to know where the results went. She needs one record for her own team and one document to pass to the doctor's office.

She was running the Prior Authorization Review skill, a Claude Code skill in Anthropic's anthropics/healthcare GitHub repository that helps payers review prior authorization requests. Its second stage, Subskill 2 (Decision & Notification), creates two output files:

- `waypoints/decision.json` is the final decision record.
- `outputs/notification_letter.txt` or `.pdf` is the provider notification.

The JSON record holds the outcome, rationale and audit details, so it is the one for her team. The letter, in text or PDF form, is the one addressed to the provider. The skill produces draft recommendations only, and they require human review before becoming final.